A student-exchange platform relays notes from host families in Vienna to parents in Seoul. The developer's prompt says only "Translate this," and the result is inserted straight into a chat bubble, where nothing but the Korean text should appear.

To have Claude translate between two specific languages, the prompt should name both the source and the target. It can also ask for the translation alone. With the Python SDK and Claude Opus 5.6:

```python
import anthropic

client = anthropic.Anthropic()

message = client.messages.create(
    model="claude-opus-5-6",
    max_tokens=1024,
    system="Translate the user's message from German to Korean. Respond with only the translation.",
    messages=[{"role": "user", "content": "Wir holen Ihre Tochter um acht Uhr ab."}],
)
```

Stating the input and output languages explicitly improves reliability. For the parents' replies, the developer swaps the two names so that the instruction reads from Korean to German.